Full access to a Google Cloud project covers only half of what federating to the Claude API takes. That project has to contain a running workload, such as a Cloud Run service or a Compute Engine instance. Workload Identity Federation (WIF) also involves creating Anthropic-side resources: a federation issuer for Google, a service account, and a federation rule linking the Google identity to it. Creating all three for the Anthropic organization requires permission in the Claude Console.